An organization whose tools already report to Netskope, Palo Alto Networks, Proofpoint, Zscaler or an in-house AI security server can, according to Anthropic, bring Claude into the same data loss prevention (DLP) program by directing Claude Enterprise to that server. What makes this possible is an open protocol that is webhook-based and has a published schema. The protocol belongs to inference hooks, announced in beta on August 5, 2026.